Claude Tag follows three steps when it uses a user's own calendar, email or documents in a channel of the user's own, meaning a channel with only the user and Claude where invited people can read the posts. Claude asks the user's permission, accesses those sources as the user, and lets the user preview what it will post before it appears in the channel.